**Which Sprinto plugin tools handle controls, frameworks and audits?**

On the Claude marketplace listing for the Sprinto plugin, three tools cover this area: `action__ADD_CONTROL_FRAMEWORK_MAP`, `action__ADD_CONTROL_TO_AUDIT` and `action__ADD_FRAMEWORK_PRINCIPLE`. Their names point to adding a mapping between a control and a framework, adding a control to an audit, and adding a principle to a framework, in that order. Audits and controls both appear among the things the listing says Sprinto helps authorized organization users manage, along with risks, vendors, people, policies, tasks and evidence. The listing gives these tools by name only, without parameters or descriptions.